**Q: As in-house counsel, I assume I won't have to pick a matter when the employment-legal international-expansion skill runs. Correct?**

Correct by default. The skill, from Anthropic's claude-for-legal repository, checks `## Matter workspaces` in the practice-level CLAUDE.md. For in-house users `Enabled` defaults to `✗`, so practice-level context is used and the matter machinery stays invisible.

If workspaces are enabled and no matter is active, the skill has Claude ask which matter applies, telling you to run `/employment-legal:matter-workspace switch <slug>` or say `practice-level`. With workspaces enabled, outputs are written to the matter folder:

```
~/.claude/plugins/config/claude-for-legal/employment-legal/matters/<matter-slug>/
```

The skill also says never to read another matter's files unless `Cross-matter context` is `on`.